A coworking-space company lets Claude book meeting rooms through a private server, and its developer hopes to change how that connection's certificates are handled by editing the live deployment in place.

For an MCP tunnel in Claude Enterprise, the certificate option is changed by replacement. The developer adds a second install (another Helm or Docker Compose deployment of the same tunnel) that uses the new option, and later removes the running one.

The overlap has two consequences. As long as both installs are connected, any request can go to either of them, so a room booking may already pass through the new one. Both also count toward the tunnel limits, including the total of at most three tunnel clients (pods and hosts). Any replacement of the tunnel's certificate authority (CA) has to be finished before this work starts.